After a week of conversations with customers, a product manager for a scheduling tool has five sets of interview notes and a planning meeting ahead. The notes overlap and wander, and she needs to turn them into a few points that her team can act on.

Combining findings from several studies or interviews is known as research synthesis, and the Design plugin for Claude lists it as one of its uses in the Claude Marketplace. The listing supplies this example prompt: "Synthesize findings from our last 5 user interviews into actionable insights". The wording asks for findings drawn across the interviews and for results that lead to action, which is what her meeting requires. With the plugin added to Claude from its listing on claude.com, she can use the prompt as written, since she also has five interviews.